**Design note: bounding and pausing span export to our collector**

*Context.* Our organization exports OpenTelemetry spans from the Claude API through a telemetry destination, the beta resource created with `POST /v1/organizations/telemetry_destinations`. We want a ceiling on how much content a single span carries, and a way to stop traces for a while without rebuilding the configuration.

*What counts as content.* For the size limit, content means model prompts and responses, and tool inputs and outputs. A long prompt and a large tool output both fall under the definition.

*Decision 1: set `traces.max_content_bytes`.* This int32 is the most bytes of content that one exported span can contain. The API enforces it before delivery by shortening longer content to that size, so the collector receives the span with cut content. Anyone who reads spans in our tracing tools should expect that a long model response may be incomplete. The alternative is `null`, under which only the API's maximum applies. Accepted values run from 1 up to that maximum, and the error for a value above it states the maximum.

*Dependency on the content mode.* The limit takes effect only when `traces.content_mode`, the setting for what exported spans contain, is `content`. A destination in `metadata_only` mode holds on to the number without applying it.

*Decision 2: pause with `traces.enabled`.* This boolean states whether the destination receives traces. A destination with `traces.enabled` set to false keeps its other settings, which include the content mode, the byte limit and any custom traces URL. We don't need to record those values elsewhere before a pause.